A team lead reviews a pull request for a service that analyzes uploaded codebases with the Agent SDK. The author set `settingSources: []` and wrote in the description that untrusted uploads are now fully handled. The lead isn't convinced.

The doubt is justified. Setting `settingSources` to `["user"]` skips the directory's settings, hooks, and `.mcp.json` servers, and `[]` also skips the account's user-level hooks and MCP servers. Neither value stops Claude from acting in the working directory, reading its files, and being influenced by what they say. Instructions embedded in an uploaded file, known as prompt injection, can still reach the agent. When a directory's contents are untrusted, the service should also apply isolation technologies, running the Agent SDK application inside a sandbox, container, or VM that restricts what the agent can access.